**`report_options`: a toolless Claude Agent SDK configuration**

`report_options` configures the report step of the Claude Cookbook vulnerability detection agent (Python, April 22, 2026). It names the model, keeps the `claude_code` preset system prompt with `ENGAGEMENT_CONTEXT` (the assessment's ground rules) appended, and passes an empty `allowed_tools` list. Unlike the find and triage options, it sets no `cwd`, since the step only reformats triaged text that is already in its prompt. `MODEL_NAME` is `"claude-opus-4-7"`.

```python
report_options = ClaudeAgentOptions(
    model=MODEL_NAME,
    system_prompt={"type": "preset", "preset": "claude_code", "append": ENGAGEMENT_CONTEXT},
    allowed_tools=[],
)
```